A shared user profile is one user profile that covers several end customers, your own customers whom you serve with Enterprise Frontier Safeguards (EFS). On Claude Platform, a non-promptable offering can use one this way. Enforcement follows the profile: if a restriction or ban is placed on the shared user profile, it affects every end customer that the profile covers.